**Q: Can the org policy review wait until after our EFS Cloud Storage bucket exists? The person who owns the project was going to handle it at the end.**

Move it to the start, and check that person's roles. Setting up customer-owned storage on Google Cloud Storage for Enterprise Frontier Safeguards (EFS, in beta) has three parts, in this order:

1. Check your Google Cloud organization policies.
2. Create and test the bucket.
3. Use the bucket in a workspace.

The project's owner may be unable to change a policy. Policy changes need `roles/orgpolicy.policyAdmin`, granted on the Google Cloud organization, and Project Owner doesn't include that role. Find out who holds it before you begin part 1.